**Q: I remember Claude Code refusing to resume a conversation that was still running in the background. Do I still have to attach or stop it by hand?**

That was the behavior before v2.1.285, when Claude Code refused and told you to open the session with `claude attach <id>` or stop it first with `claude stop <id>`. From v2.1.285, if the conversation you resume with `claude --resume` or `/resume` belongs to a background session that is still running, Claude Code opens the running session itself.

With `--bg` on the command line, the resume becomes a background dispatch instead. Certain conditions also still prevent opening, including piped or redirected input or output, flags such as `--model` or `--max-turns`, and agent view being turned off.